The session sandbox in Claude Managed Agents (beta) is where built-in tools execute, and they operate against `/workspace`. An agent gets them from the entry `{"type": "agent_toolset_20260401"}`. Under the Claude Agent SDK, the same tools run in your process against your filesystem. Custom tools do not move into the sandbox. A function declared as `{"type": "custom", ...}` keeps executing in your own process after the migration.